A plant manager wants the paperwork that Claude for Manufacturing produces to look like her own plant's forms, and she asks which documents she should dig out. Group 9 of the interview in the plugin's `onboarding` skill collects five templates, each specific to the plant and often to a customer program. Each one feeds a particular skill:

- The NCR (nonconformance) form is consumed by `ncr-writeup`.
- The 8D format is consumed by `root-cause-capa`.
- The quote layout is consumed by `quote-build`.
- The supplier RFQ package is consumed by `supplier-quote-request`.
- The trade study memo is consumed by `trade-study-report`.

Claude asks for them as files with the line: "Send me one real example of each and I'll work out the shape from it — no need to describe them."